A monitoring job that only looks at Claude Enterprise invites needs no write scope. It might loop over `client.organization.invites.list(limit=20)` in the Python SDK (`GET /v1/organizations/invites`) or fetch one invite by ID (`GET /v1/organizations/invites/{invite_id}`). The scope for both Admin API reads is `read:members`; a key with the read-only `read:org_audit` scope can call them too.

```python
client = anthropic.Anthropic()

invite = client.organization.invites.retrieve("invite_01QrStUvWxYzAbCdEfGhIj")
print(f"email: {invite.email}")
print(f"status: {invite.status}")
```